**Turning on SSH remote sessions for one domain**

To let Claude Desktop on third-party (3P) run Code sessions over SSH on hosts in `dev.example.com`, an administrator supplies the array `["*.dev.example.com"]`. If the configuration arrives as a bootstrap response, the key for it belongs within the `codeSurface` object. With a registry policy or a `.mobileconfig`, the array has to be written as a JSON string. On Linux, it goes into `/etc/claude-desktop/managed-settings.json` as a plain array, next to the existing settings. The key is `sshHostAllowlist`, and the feature needs Claude Desktop 1.40609.0 or later:

```json
{"sshHostAllowlist": ["*.dev.example.com"]}
```